If a batch holds requests labeled `"req-1"` and `"req-2"`, the result for `"req-2"` may show up first. The Claude Message Batches API gives no fixed ordering for results read with `ResultsStreaming` in the Anthropic C# SDK, so an item's position says nothing reliable about its origin. The label assigned to the request does, and C# code reads it from `item.CustomID`.

```csharp
await foreach (var item in client.Messages.Batches.ResultsStreaming(batch.ID))
{
    if (item.CustomID == "req-2")
    {
        Console.WriteLine("Found the result for req-2");
    }
}
```